**Meta Ads by Markifact: An Overview**

Meta Ads by Markifact is a plugin listed in the Claude marketplace. Its purpose is to let a person create, manage and report on Meta Ads, meaning advertising on Facebook and Instagram, from within Claude. The developer is Markifact, and the marketplace files the plugin under two categories, Marketing and APIs.

The plugin's marketplace listing credits the advertising work to what it calls Markifact's Meta Ads MCP, and the abilities it describes fall into three groups. The first is building: it creates Facebook and Instagram campaigns, ad sets and ads. The second is management, which covers budgets, bids, audiences and creatives. Reporting is the third group, and here the listing says that the MCP pulls reports with breakdowns. These groups line up with the three verbs that open the listing's description: create, manage and report.

One condition is attached to this work. In the listing's words, "Every change waits for your approval." By that account, an adjustment to a budget or the creation of a new ad set is held until the user agrees to it.

The marketplace also shows a developer tier for the plugin, and that tier is Verified. The label concerns who made the plugin: Verified plugins come from developers whose identity Anthropic has verified. For Meta Ads by Markifact, the developer named on the listing is Markifact.